**Endpoint for run history, failures only?**

*Claude Managed Agents, raw HTTP. Need a weekly digest of failed firings for one deployment.*

Call ListDeploymentRuns, part of the Claude Managed Agents beta. A deployment run is the record written for each trigger attempt of a scheduled deployment. The deployment's ID goes in the query string, and `has_error=true` narrows the list to failures:

```
GET /v1/deployment_runs?deployment_id=...
GET /v1/deployment_runs?deployment_id=...&has_error=true
```

Results are paginated, so one response may not hold everything your digest needs. Send `anthropic-beta: managed-agents-2026-04-01` on raw requests. The SDK equivalents are `client.beta.deployment_runs.list` in Python and `client.beta.deploymentRuns.list` in TypeScript, and both set the header automatically.